**Q: I'm leaving my job on Friday and I have a private Claude project full of onboarding material that my replacement needs. Will she be able to pick it up after they remove me?**

Not if it stays private. Once you're removed from a Claude Team or Enterprise organization, other members can't access projects whose visibility you set to private. Change the project's permissions before you go, in one of two ways: let everyone in the organization edit it, or invite specific people, such as your replacement, and grant them "Can edit" permissions.

The new version of projects (beta) behaves differently. There, projects stay with the removed user's account and other members can't open them, though they return if the account is re-added.